**Q: What are `OfUser`, `OfAssistant` and `OfSystem`? Autocomplete shows them on `anthropic.MessageParam` after I bumped the Claude Go SDK.**

They are the three alternatives of a union. In v2 of the Go SDK (API version `2026-10-21`), you set the field matching the message's role: `OfUser` holds a `*UserMessageParam`, `OfAssistant` an `*AssistantMessageParam`, and `OfSystem` a `*SystemMessageParam`.

```go
// v1
anthropic.MessageParam{
	Role:    anthropic.MessageParamRoleAssistant,
	Content: blocks,
}

// v2
anthropic.MessageParam{OfAssistant: &anthropic.AssistantMessageParam{
	Content: blocks,
}}
```

Leave `Role` out of the literal, because each role's type marshals its own role. `BetaMessageParam` is restructured in the same way. The SDK sends the same message JSON as v1 did, apart from the order of keys in a beta system message.